**From a destination to its setting value**

Decide first which service should answer the model calls of your self-hosted Claude Managed Agents server, then look up the matching value of `inference.provider`:

| Destination | Value |
| --- | --- |
| A model gateway that you run | `gateway` |
| Microsoft Foundry | `foundry` |
| Claude Models on Google Cloud (Google managed) | `vertex` |
| Amazon Bedrock | `bedrock` |
| The Claude API | `anthropic` |

Only the last row needs no change to the setting, because it's the default. In that case the credential that the server presents is `ANTHROPIC_API_KEY`.